To let Claude fetch only the links a user supplied, switch off the other two origins that Claude Platform's web fetch tool accepts. Client-side tool results map to the key `client_tool_results`, and earlier web search or web fetch results map to `server_tool_results`. User messages map to `user_input`, which keeps the `{"type": "all"}` default shared by all three keys when omitted.

```json
{
  "type": "web_fetch_20250910",
  "name": "web_fetch",
  "url_sources": {
    "client_tool_results": { "type": "none" },
    "server_tool_results": { "type": "none" }
  }
}
```

The optional parameter holding these keys is `url_sources`, which also works with `web_fetch_20260209`, `web_fetch_20260309`, and `web_fetch_20260318`.